Keeping a prompt cached for an hour on the Claude API involved an extra step before August 13, 2025: the request had to carry a beta header. Anthropic announced on that date that the header was no longer required. The option affected by this change was the 1-hour cache duration, which belongs to the prompt caching feature.